When approving or rejecting a tool call in Claude Managed Agents, the client refers to the call by its event's ID, typically `sevt_...`, and not by a `toolu_...` ID. That ID is `event.id` on the `agent.tool_use`, `agent.mcp_tool_use` or `agent.custom_tool_use` event. This TypeScript snippet rejects a call:

```ts
await client.beta.sessions.events.send(session.id, {
  events: [{ type: 'user.tool_confirmation', tool_use_id: event.id, result: 'deny' }],
})
```

The `user.tool_confirmation` field that carries the ID is `tool_use_id`.